Knowledge Graph Construction with Claude is a guide in Anthropic's claude-cookbooks repository on GitHub, where it sits in the `capabilities/knowledge_graph` directory. Its subject is how to build knowledge graphs with Claude when the starting material is unstructured text. The parent `capabilities` directory is the Capabilities part of the Claude Cookbooks, a collection of guides in which each one explores a particular capability of Claude in depth.